**Where a report goes**

Jerome supervises moderators at a US-based photo-sharing service that uses Anthropic's API. His draft playbook says to delete abusive images of children and ban the account, with no step for telling anyone outside the company.

The playbook is missing a reporting step. US-based platforms with actual knowledge of apparent child sexual abuse material (CSAM) are legally required to report to the CyberTipline, the reporting system of the National Center for Missing & Exploited Children (NCMEC). Jerome's company can register with NCMEC to gain access to it, and NCMEC publishes additional legal resources on reporting obligations.

Platforms operating in other jurisdictions should consult local reporting requirements, and INHOPE maintains a directory of national hotlines. This information from Anthropic is not legal advice, so Jerome should consult his company's own legal counsel about its specific obligations.